**Q: Software target. Which metrics does datapack-builder capture, and how are they formatted?**

For Technology/SaaS companies, the datapack-builder skill in Anthropic's investment-banking plugin captures ARR (Annual Recurring Revenue) and MRR, customer count by cohort, CAC (Customer Acquisition Cost) and LTV (Lifetime Value), gross and net churn rate, and net revenue retention. It also lists the Rule of 40, defined as growth % plus EBITDA margin %, and the magic number, a measure of sales efficiency. On formatting, ARR is shown as currency with $, customer count is a plain number without $, and rates are percentages.